A student has inherited an MCP server whose startup code opens a database connection that stays alive across requests. His job is to add a query tool, and he cannot see how the tool gets hold of that connection.

The Python guide in Anthropic's mcp-builder skill answers through the context. In FastMCP, the MCP Python SDK's high-level framework, a lifespan function sets up long-lived items and yields them as a dict such as `{"db": db, "config": config}`. A tool declares a `ctx: Context` parameter, which FastMCP can inject automatically, and reads an item by its key from `ctx.request_context.lifespan_state`:

```python
@mcp.tool()
async def query_data(query: str, ctx: Context) -> str:
    '''Access lifespan resources through context.'''
    db = ctx.request_context.lifespan_state["db"]
    results = await db.query(query)
    return format_results(results)
```

The key `"db"` is the same one that the lifespan function used in the dict it yielded.